Claude Mythos 5.1 accepts two kinds of input, text and images, and produces one kind of output, text. Its training data cutoff is June 2026. Its reliable knowledge cutoff, the date through which the model's knowledge is most extensive and reliable, is June 2026 as well. Access to the model is limited to organizations verified through Anthropic's verification programs.